A catering-quote generator treats client setup as a one-time job: check the client, cache the results, never look again. Its maker serves Claude through Amazon Bedrock with Enterprise Frontier Safeguards (EFS), which keeps retained prompts and responses in customer-controlled storage.

Two habits keep EFS access working. The platform tracks every end customer's approval status, and it uses Anthropic's newest eligibility list for each new end customer. In the Anthropic Python SDK:

```python
client = anthropic.Anthropic()

profile = client.user_profiles.retrieve(profile_id)
print(profile.programs)

page = client.beta.user_profiles.eligibility_lists.list(
    policy="efs_edc_20261119",
    limit=1,
)
for version in page.data:
    print(version.id)
```

The first call retrieves the user profile that identifies an end customer to Anthropic; an approved one has `programs.efs.status` equal to `active`. The second, in the SDK's beta namespace, gives the newest list's ID, which starts with `elst_`.